**Old checkpoints stay checkable across a planned key rotation**

Say a verification job stored a signed checkpoint of its Access Transparency transparency log on Monday, and a planned rotation switched the signing key on Tuesday. On Wednesday the stored checkpoint still verifies. Its signature was made by the previous key, and that key has not left the published set: the Compliance API keeps earlier keys in the `log_keys` array of `GET /v1/compliance/transparency_log/keys`. The transparency log is in beta, so its endpoints and response shapes can change.